An event-catering quote builder pins its Ruby dependencies so that only non-breaking releases get in. Its build also runs a type checker against the Claude gem's signatures, and the developer assumes those signatures stay frozen until the next major release.

That assumption doesn't match the versioning policy of the Anthropic Ruby SDK. The `anthropic` gem follows SemVer (semantic versioning) conventions, and it classes improvements to its `*.rbi` and `*.rbs` type definitions as non-breaking changes. Those files are non-runtime: they describe types, with RBI being the format that Sorbet uses.

An improved type definition can therefore arrive without a new major version. For the quote builder, the practical step is to rerun the type check after every update of the gem, including the small ones that its pin allows.